An in-house trademark counsel is planning the next half year and wants to know which registrations and fees come due. Her company keeps its assets in the register used by the portfolio skill, part of the ip-legal plugin in Anthropic's claude-for-legal GitHub repository. The skill's Mode 2 produces an IP deadline report:

```
/ip-legal:portfolio --report [--days 30|60|90|180]
```

With no `--days` value, the report looks 90 days ahead. For six months she runs:

```
/ip-legal:portfolio --report --days 180
```

The register, `portfolio.yaml`, stores computed deadlines for each asset, but the skill tells Claude to refresh those computations for every asset before producing the report rather than relying on stored dates alone. The resulting dates are still reference only, to be verified against the registry of record before filing or paying.